**Custom tool names in `allowed_tools` (Claude Agent SDK, Python)**

`allowed_tools` lists custom tools by the pattern `mcp__{server_name}__{tool_name}`, with two underscores between the parts. In this example, `check_policy_claude` is a `@tool` handler whose tool name is `check_policy`, bundled in a server named `expense`, so the entry is `mcp__expense__check_policy`:

```python
from claude_agent_sdk import ClaudeAgentOptions, create_sdk_mcp_server

policy_server = create_sdk_mcp_server(name="expense", tools=[check_policy_claude])
expense_system_prompt = "You approve or flag expense submissions."

expense_options = ClaudeAgentOptions(
    model="claude-sonnet-5-5",
    system_prompt=expense_system_prompt,
    mcp_servers={"expense": policy_server},
    allowed_tools=["mcp__expense__check_policy"],
)
```